**We're on Legacy ZDR and the error says to update the workspace. Do we follow it?**

*Our organization has Legacy Zero Data Retention. Creating a workspace through the Claude Admin API for Enterprise Frontier Safeguards customer-owned storage returned `workspace_created_incomplete`, and the message tells us to update the workspace. I was about to do that.*

Hold off on the update. For an organization with Legacy Zero Data Retention (ZDR), the right response to that message is to archive the workspace and then create a new one.

The workspace to archive is the one the message points to, named in `error.details.workspace_id`. It already exists, so simply resending the original create would add a second workspace beside it. Organizations without Legacy ZDR follow the message as written. Enterprise Frontier Safeguards is in beta.